On its Word path, where every document is an editable Word file, the `k12-lesson-plan-creation` skill (GitHub repository anthropics/k12-teacher-skills) sets two rules for Claude's prose. The first concerns vocabulary: the only format word Claude is to use is "Word document". The second concerns the `.html` files that the render command writes next to the Word files: Claude is told never to link them and never to name them.